A wedding planning assistant has just produced its first automatic summary of a long chat, and the developer is unsure whether to store it or discard it.

It has to be sent back. Threshold compaction, in beta on the Messages API, returns its summary as a `compaction` block, and later requests must include that block for the conversation to continue with the shortened prompt. The simplest method is to append the entire response content, add the next user turn, and call the API again with the same beta header and edit. In Python:

```python
messages.append({"role": "assistant", "content": response.content})
messages.append({"role": "user", "content": "Now draft the seating chart"})

response = client.beta.messages.create(
    betas=["compact-2026-01-12"],
    model="claude-opus-5-6",
    max_tokens=16000,
    messages=messages,
    context_management={"edits": [{"type": "compact_20260112"}]},
)
```

Because `response.content` holds every block, this code works whether or not a given reply included a summary.